**What does this mean? I ran the Claude Code PowerShell installer on Windows and got `Failed to download binary: The process cannot access the file ... because it is being used by another process`. I figured my internet was flaky.**

Although the message begins with a download failure, the detail after the colon points to a locked file. The installer tried to write into `%USERPROFILE%\.claude\downloads` and couldn't.

Two causes are typical. An earlier Claude Code install attempt may still be running, or antivirus software may be scanning a partially downloaded binary in that folder. Close any other PowerShell window that's running the installer and let the antivirus scan let go of the file. After that, delete the downloads folder and run the installer again.